Update Bundle Repositories (`POST /v1/organizations/claude_tag/bundles/{bundle_id}/repositories`), a Claude Tag endpoint in Anthropic's beta organization API, replaces a Bundle's lists of GitHub repositories but leaves as it is any access that a read does not return. There is one exception: adding `owner/*` removes access to a repository that Claude's GitHub App no longer reaches in that GitHub organization.